**How do I print Claude's reasoning, its tool calls and its reply separately in Python? I'm on Claude Sonnet 4.6 with a manual budget and want thinking between tool calls.**

Loop over `response.content` and branch on each block's `type`. This Anthropic Python SDK request uses manual extended thinking, two tools and the `interleaved-thinking-2025-05-14` beta, which works on Claude Sonnet 4.6 but is deprecated there:

```python
import anthropic

client = anthropic.Anthropic()

calculator_tool = {
    "name": "calculator",
    "description": "Perform arithmetic calculations.",
    "input_schema": {
        "type": "object",
        "properties": {"expression": {"type": "string"}},
        "required": ["expression"],
    },
}
database_tool = {
    "name": "database_query",
    "description": "Query the product database.",
    "input_schema": {
        "type": "object",
        "properties": {"query": {"type": "string"}},
        "required": ["query"],
    },
}

response = client.beta.messages.create(
    model="claude-sonnet-4-6",
    max_tokens=16000,
    thinking={"type": "enabled", "budget_tokens": 10000},
    tools=[calculator_tool, database_tool],
    messages=[{"role": "user", "content": "What do 150 units of product A earn at $50 each?"}],
    betas=["interleaved-thinking-2025-05-14"],
)

for block in response.content:
    match block.type:
        case "thinking":
            print(block.thinking)
        case "tool_use":
            print(block.name, block.input)
        case "text":
            print(block.text)
```

Each type keeps its data in different fields: `thinking`, `name` with `input`, and `text`.